Priyanka has just joined a three-person startup that makes a recipe-planning app. Her first ticket is to add a feature that calls the Claude API, and her teammate has left her a short list of chores to sort out before she writes any code: get a key for the app's requests, find out how to see how much the team is using, and work out where the bill is handled. She assumes that these are three separate places and starts hunting for each one.

All three are in the Claude Console. The Claude API is what a developer builds with, and the Console is where that developer manages API keys, usage, and billing. Priyanka should go to the Console for her key, return to it when she wants to look at the app's usage, and send whoever pays the startup's bills there as well.